**Which JQL functions deal with sprints, versions and related issues?**

The JQL reference in the jira-api skill, from Anthropic's claude-tag-plugins repository, names three sprint functions for Jira's query language: `openSprints()`, `closedSprints()` and `futureSprints()`. Its issue functions are `linkedIssues("PROJ-1")`, `issueHistory()`, `watchedIssues()`, `votedIssues()` and `parentEpic("PROJ-1")`. For versions it lists `latestReleasedVersion("PROJ")`, `unreleasedVersions()` and `earliestUnreleasedVersion("PROJ")`. In these signatures `PROJ` is a placeholder for a project key and `PROJ-1` is a placeholder for an issue key, so `linkedIssues` and `parentEpic` are shown taking an issue, while `latestReleasedVersion` and `earliestUnreleasedVersion` are shown taking a project. The others appear with empty parentheses.